**In Claude Academy's RAG walkthrough, why does the medical text get any software score at all?**

Because of the word "bug." The walkthrough of retrieval-augmented generation (RAG) explains embeddings with an imaginary model that always returns two numbers. The first says how much the text talks about the medical field, and the second how much it talks about software engineering.

The medical research chunk describes XDR-47 as a "bug" not seen before. It gets `[0.97, 0.34]`: very medical, and somewhat software-related because of that word. The effect also runs the other way. The software engineering chunk mentions "infection vectors" in distributed systems and gets `[0.30, 0.97]`, which is strongly software-focused with some medical weight from that phrase. The two-number model exists only to make the concept clear.